To get a search report shaped the way he wants it, a marketer can tell Claude where to look: weigh the latest seven days against the seven before, keep only particular countries, call out meaningful movement, and format the write-up in a chosen template. Afterwards the output stays open to edits and further questions. This is how Anthropic's growth marketing lead, Austin Lau, handles Google Search Console data in Claude Cowork, as he explained in his June 3, 2026 piece "Best practices for getting started with Claude Cowork."